**Writing a handler for the memory tool. Which operations must I cover, and what path does Claude use?**

The Claude API's memory tool, a client-side tool for keeping files across conversations, operates on files in a `/memories` directory. It supports six commands:

- `view`
- `create`
- `str_replace`
- `insert`
- `delete`
- `rename`

Your handler should recognize all six by those exact names, since your implementation is what controls storage. Together they let Claude read files, make new ones, update existing ones and remove them, with the results persisting between sessions. If you work in Python, TypeScript, Java or C#, the SDK has helper classes or functions for building this backend.